`Authentication error · This may be a temporary network issue` is a Claude Code message that can appear in a cloud session. As its wording says, the cause may be a passing network problem. When the message shows up in a Claude Code cloud session, the fix is a single step: send your message again.